**Q: My Server Card hosting report in MCP Inspector shows a mix of failures and warnings. What separates them?**

Failures are missed requirements, such as a schema error or a missing CORS header. Warnings are recommendations that the host missed, such as a wrong media type, plain HTTP or a different `Cache-Control`. A card served over plain HTTP therefore earns a warning, while a card with a schema error fails.

That grading in **Server Card Hosting Checks**, the web client report (Inspector 2.21.0 and later) on how a remote MCP server's JSON card is served, follows the ext-server-card discovery guidance. Where the guidance leaves a choice, it follows the `sep-2127-server-card` conformance scenario.